A real estate listing tool passes property photos to Claude as web links and floor-plan PDFs as previously uploaded files. Generating descriptions works, but when the developer tries to measure the same request in advance with the Claude API's `messages/count_tokens` endpoint, the reply is `invalid_request_error`.

The token counting endpoint refuses `image` or `document` blocks whose source is of the `url` or `file` kind, although the Messages API takes them. Images and PDFs are countable only when sent as base64. The fix is to load the bytes, encode them and embed them in the counting request. In Python, a floor plan is encoded like this:

```python
import base64

with open("/path/to/document.pdf", "rb") as pdf_file:
    pdf_base64 = base64.standard_b64encode(pdf_file.read()).decode("utf-8")
```

Each photo gets the same treatment and is sent with a source of `"type": "base64"`, its `media_type` and the encoded string as `data`.